**I wrote a `startChat()` helper in PHP that builds a Claude Managed Agents agent and a session together. It's called per visitor. Anything wrong with that?**

The agent half is in the wrong place. Agents are persistent: you create one once and reference it by ID afterwards, so `$client->beta->agents->create` doesn't belong in the request path. Split the helper in two. A setup step creates the agent and saves the ID that comes back. The per-visitor code reads that saved ID and passes it as `agent:` to `$client->beta->sessions->create`.

For the setup step, the recommended route is version-controlled definition files synced by the Anthropic CLI command `ant apply`. If you must provision programmatically, calling `agents->create` from PHP is fine, as long as it runs during setup.